**Telemetry exports went silent after we revoked an old token on our observability platform. Terraform was supposed to have swapped it. What happened?**

Check which credential ran the apply. If the Anthropic Terraform provider used a personal or service account key scoped to the organization, the Claude API may have refused it. When an apply replaces an OpenTelemetry destination's credentials and the API refuses the key, the destination (`anthropic_telemetry_destination`) keeps its old credentials. Its exports stop once your observability platform revokes them.

To change OpenTelemetry destinations, workspace members or external keys, give the provider block a credential with `org:admin` instead: a federation profile whose rule has that scope, or a login with `--scope org:admin`. Then apply again.